"Technical Issues," "Billing Questions," and "General Inquiries" are the three broad categories in a sample hierarchical ticket classifier built with Claude. A top-level classifier chooses among them, and each has its own sub-classifier to refine the label:

* **Technical Issues:** Software Installation, Hardware Troubleshooting, Network Connectivity and others.
* **Billing Questions:** Invoice Clarification, Payment Processing and Refund Requests.
* **General Inquiries:** Product Information, Order Status, Partnership Opportunities and others.